**Q: I'm new to MCP tasks. If something goes wrong, where do I look for the error?**

There are two places, because SEP-2663, the Model Context Protocol Tasks Extension (Final status, created 2026-04-27), defines two error reporting mechanisms. A task is the asynchronous handle a server can return for `tools/call` instead of a final result, which the client then polls with `tasks/get`.

Protocol errors are standard JSON-RPC errors for protocol-level issues, such as asking about a `taskId` that doesn't exist. Task execution errors are errors in running the underlying request, and they are reported through the task's status.

SEP-2663 is preserved as a historical record of the accepted design, so the current MCP specification is authoritative for later changes.